**Q: Which starter packs does Legal Builder Hub suggest for privacy counsel, product counsel, tiny teams and people who write their own skills?**

The Legal Builder Hub cold-start interview maps each of those profiles to a starter pack, meaning the skills it recommends installing first:

- **Privacy counsel** are pointed to the privacy-legal plugin plus any community DPA/PIA skills.
- **Product counsel** are pointed to the product-legal plugin plus community marketing-review skills.
- **Solo lawyers and small teams** get lightweight skills throughout, with triage skills favored over full review skills.
- **Builders** get the raw registries and the skills-qa framework, on the expectation that they will build and validate their own.

These are recommendations, and you choose which ones to install.